One ad for a language-learning app outperformed everything else the growth team ran last quarter. The team lead now wants more out of it: fresh opening lines so it does not wear out, versions shaped for other channels, and editions for viewers who speak other languages.

Runway's Claude Marketplace listing describes this under the heading "Scale what works." According to the listing, Runway Agent turns a winning ad into new hooks, formats and languages for every channel. A hook is the opening that catches a viewer's attention. Runway Agent is the Claude-powered agent at the center of Runway Creative, an AI platform for generating and editing video, images and audio. The starting point is an ad that has already proven itself, and the three kinds of variation the listing names, hooks, formats and languages, line up with the three things the team lead asked for.